**Measuring a fold in the single-agent-loop-kit**

Step 3 of Anthropic's single-agent-loop-kit (GitHub repository anthropics/single-agent-loop-kit), titled "Fold a subagent into the main agent", turns a subagent into a skill and tools inside the main agent. Measurement of the fold begins by running the eval as the next variant, meaning the next scored version of the system. A `change.md` file is written in the variant directory, and its first line says what changed. The result is then compared with the last variant that was kept:

```bash
python3 <skill folder>/scripts/compare.py .claude/hillclimb/<flow> <last kept variant> <this variant>
```